A research assistant has run many solver agents across several contest problems at once and now faces a pile of answers with no way to tell which question each belongs to. The math-olympiad skill, in Anthropic's anthropics/claude-plugins-official repository, prevents this when problems are batched in one Workflow. It tells Claude to set `opts.label` on every `agent()` call so that the label includes the problem ID, for example:

```
label: "P3:solver:2"
```

The skill warns that without labels, 36 results come back with no problem association. The problems should still run in parallel. According to the skill, the label is what matters, not the ordering, so each result is matched to its problem by the ID in its label rather than by when it returned.